Beta and research preview features in Claude can vary in performance and reliability. These labels mark features that Anthropic offers ahead of general availability, and such features have not been through the same level of polish as generally available ones. The caution covers both labels, including beta, even though beta features are considered stable enough for regular use.